The hosted configuration of the Enterprise Admin Console, which manages Claude Desktop on third-party (3P) deployments, does not accept every value of the keys that it can hold. It refuses some of them. Two examples are an API key or token placed in a request header, and the Claude API chosen as the inference provider. An "Admin Console" badge on a key therefore does not mean that all of its values are allowed there.